**Three of us use the same browser profile at the front desk. If I delete what Claude learned about my writing in Outlook, that only touches my own stuff, right?**

Not entirely. When several users share a browser profile, "Delete what Claude has learned about my writing" in Claude for Outlook leaves data that is stored under another user's key. Your coworkers' keyed data stays.

Two things reach beyond you, though. The Writing style and Instructions fields are shared by everyone on that profile, so both fields change for all three of you. The add-in also deletes data that was stored while it had no per-user key to mark it with, because that data may be yours.